A reviewer checking whether a customer-held Enterprise Frontier Safeguards (EFS) bucket on Amazon S3 accepts connections without TLS will find that it does not. Anthropic's CloudFormation template puts a `Deny` on `s3:*` for all principals, against both the bucket ARN and everything under it, triggered by a `Bool` condition in which `aws:SecureTransport` equals `"false"`. That bucket policy statement is called `RequireTls`. Like the rest of the bucket policy, it should not be edited after the stack is deployed.